The `me` context in the Zoom API is a substitute for `userID` in an endpoint path: it targets the user associated with the access token. The zoom-oauth skill in the partner-built Zoom plugin for Claude lists three endpoints that accept it, with their HTTP methods:

| Endpoint | Methods |
|---|---|
| `/v2/users/me` | GET, PATCH |
| `/v2/users/me/token` | GET |
| `/v2/users/me/meetings` | GET, POST |